**Troubleshooting: removing and restoring plugins in Anthropic's directory**

These entries cover the developer portal at claude.ai/directory/manage, where authors submit plugins from GitHub repositories to Anthropic's directory and manage them afterward. Open a plugin's page from **Submissions**.

**The header menu shows "Delist requested."**
Delisting means asking the directory to stop listing a live plugin. After someone selects **Delist plugin**, the menu in the page header displays **Delist requested** for as long as that request is pending. If the plugin is still visible in one of the Claude apps, keep in mind that a delisting can take time to reach all of them.

**I selected Relist plugin, and the plugin isn't back.**
**Relist plugin** is the control for restoring a delisted plugin, but it isn't an instant switch. It files a request, which the directory can either apply directly or send to a reviewer. The request can also be declined.

**A submission I withdrew is gone from my list, and I want it back.**
Its absence is expected, since **Withdraw submission** takes a never-published submission off your list and out of scanning and review. To try again, submit the same repository and path. Doing so reopens the withdrawn submission.

**I withdrew some submissions but have still reached the submission limit.**
The directory has a limit of 10 submissions per 24 hours, and withdrawn submissions continue to count toward it. Withdrawing therefore doesn't make room for another one. To catch formatting and structure problems before you submit, run this from the folder that contains the plugin folder:

```
claude plugin validate ./<plugin-folder>
```

The portal's **Validate** step runs more checks than this command does.